**Worked example: four results for one tool call (async tools, Claude Messages API)**

A coding agent on the Claude Messages API has a slow `run_tests` tool and has declared the wait tool, which Claude calls when it has nothing else to do or say until a result arrives. Async tools let the application answer one call, `toolu_01`, several times.

**First result.** The application starts job 12 and answers at once with a `tool_result` whose `status` is `"running"`. Claude calls `wait`.

**Second result.** A result sent in a later message for an earlier call is a late result, and it may be marked running again. That makes it a progress update. The application answers the wait call and adds this block to the same message:

```json
{
  "type": "tool_result",
  "tool_use_id": "toolu_01",
  "content": "Job 12: 120 of 228 tests done so far. FAILED test_login",
  "status": "running"
}
```

The words "so far" tell Claude that the job isn't over. Suppose Claude now tells the user about `test_login` and calls no tool, so `stop_reason` is `end_turn`. This is ordinary behavior while a call runs, and job 12 is still open.

**Third result.** The next update names job 12 again, says that it's still running, and lists only new failures. It omits `test_login`, because Claude has already received that line.

**Final result.** Suppose the third result happened to carry the last of the output. After Claude responds to it, the call still needs an ending:

```json
{
  "type": "tool_result",
  "tool_use_id": "toolu_01",
  "content": "Job 12 has finished."
}
```

A final result needs no `status`. A `completed` result without `content` is also valid, but Claude might respond to it by calling `wait` for more output, so the short sentence is worth sending.